**How a credential helper script knows whether to prompt the user**

A credential helper script for Claude Desktop on 3P (third-party mode) may need to choose between prompting the user and running without a prompt. The helper is the executable configured in `inferenceCredentialHelper`, and its job is to print the inference credential. To support that choice, the app provides the script with a value it can check before prompting, and it sets this value under the name `CLAUDE_HELPER_CONTEXT`.